Every match night, a basketball statistics app has to caption hundreds of shot and scoring charts on a thin budget. Two Claude Platform levers apply: the choice of model, and effort, a per-request setting that trades intelligence for cost.

Anthropic compared models running alone at `low` effort on Chartography, a 100-question chart-reading benchmark, on Claude Managed Agents. Claude Opus 5.5 was both the cheapest and the most accurate, scoring 68.7 for about $0.03 USD a chart. Claude Fable 5.1 scored 62.5 for $0.15 USD, and Claude Opus 5 scored 49 for $0.16 USD. Those costs assume routine use with a cached system prompt and tools, and run-to-run spreads on the benchmark reached 10 points. Among these three models, Claude Opus 5.5 at `low` is the one for the app to trial first on its own charts.